**Q: I've written assessments for years, and two things still trip me up: "No, because…" style options and rounded answers. What does Anthropic's k12-check-for-understanding skill say about them?**

The skill, in the anthropics/k12-teacher-skills repository, lists both as recurring sources of a second defensible answer. When choices are whole statements such as "No, because…", several can carry the correct verdict and differ only in justification. According to the skill, that design works only when the stem (the question text) asks to be judged on the reasoning. On rounding, it says a choice correct to the nearest whole unit is defensible against a key correct to the tenth unless the stem fixes the precision. Both checks fall under Gate A, which requires exactly one defensible answer per multiple-choice item.